Priya, a second-year associate, has been handed a question about an indemnification clause. Her usual routine ends with twenty browser tabs and a document of pasted links that she still has to turn into an argument for the partner.

Claude Cowork fits this job. The Claude Academy use case "Legal research," listed at about 10 minutes, shows how to get a structured memo with citations instead of a list of links. Priya can add the optional Litigation Legal plugin, connect tools such as CoCounsel Legal (Thomson Reuters), and select a working folder holding the request, the facts and a prior memo. She then asks Claude for a memo with a question presented, a short answer, a discussion grouped by authority and a list of open issues, with every proposition cited to the source Claude relied on.